**Reply to a partner: where Claude's fallback credit works in your deployments**

Hi Tomas,

You asked whether your three Claude deployments can use fallback credit, the token that a refusal returns so that a retry on another model isn't charged twice for caching the conversation. I'll take them in turn.

Your Amazon Bedrock service calls the Messages API with `claude-sonnet-5-6` and has its own retry logic, so it qualifies. The supported models are `claude-fable-5-2`, `claude-mythos-5-2`, `claude-fable-5-1`, `claude-mythos-5-1`, `claude-fable-5`, `claude-opus-5-6`, `claude-opus-5-5`, `claude-opus-5`, `claude-sonnet-5-6` and `claude-sonnet-5-5`. Bedrock has no workspaces, so the token there is bound to your caller identity. Claude Models on Google Cloud (Google managed) works the same way.

The feature is in beta everywhere it's offered: the Claude API, Amazon Bedrock, Amazon Bedrock (bedrock-runtime), Claude Platform on AWS, Claude Models on Google Cloud (Anthropic managed and Google managed) and Microsoft Foundry.

Your Microsoft Foundry service is on a supported platform, but you said that it needs no custom retry behavior. Server-side fallback or client-side fallback suits that case, and both apply the credit for you. Handling the token yourself is for teams that write their own retry.

Your Managed Agents application can't redeem a token, because fallback credit exists only on the Messages API. It needs separate handling for the refused turn.

One more point, since you mentioned trying Resumable Messages: requests that use it get the same credit from the resumption token when you retry on another model. A request that turns on `resumption` can't send `fallback_credit_token`.

Best,
Hana